Menu translation, allergen tagging and review replies run as separate services at a food-delivery marketplace, each launched in a different quarter on whichever Claude Sonnet was handy. The platform engineer wants one allowlist so that nobody deploys a mistyped Sonnet name.

Four Claude Sonnet models are current and Active: Claude Sonnet 5.6, Claude Sonnet 5.5, Claude Sonnet 5 and Claude Sonnet 4.6. Their aliases, the exact strings that the Claude API takes as model IDs, fit in a small Python mapping:

```python
SONNET_ALIASES = {
    "Claude Sonnet 5.6": "claude-sonnet-5-6",
    "Claude Sonnet 5.5": "claude-sonnet-5-5",
    "Claude Sonnet 5":   "claude-sonnet-5",
    "Claude Sonnet 4.6": "claude-sonnet-4-6",
}
```

None of the four has a separate dated ID. Each offers a 1M-token context window and a 128K-token max output, so the services need no per-version size rules. The allowlist is useful because an incorrect ID causes an API error.